Someone who uploads several versions of the same agreement, or who asks "how has [provision] evolved" or "where's the latest [clause]", is asking about a contract's history. So is a user who types "show me the amendment history" or "what changed in this contract over time". These are the situations that Anthropic's claude-for-legal repository assigns to amendment-history, the commercial-legal plugin's skill for tracing a base agreement through its amendments.